An infectious disease physician plans to compare a new antibiotic against an existing drug rather than a dummy pill, aiming to show that it is not worse. A reviewer asks where she explains those two decisions.

The place is Section 4.2, Scientific Rationale for Study Design, in the NIH/FDA clinical protocol template included with the clinical-trial-protocol skill of Anthropic's anthropics/healthcare repository. It asks for the rationale for the type and selection of control, with placebo, active drug, dose-response and historical as examples. It also asks for the rationale for the study design, for example non-inferiority as opposed to superiority.

There is a third request: a discussion of known or potential problems with the chosen control group in light of the specific disease and intervention(s) being studied. She writes why she chose an active drug control, why a non-inferiority design, and what problems that control could bring for this infection.